Human review and approval still govern regulated activities, including investment recommendations, client communications and compliance determinations, when an advisory firm uses Claude. To keep the advisor in control, critical tasks need approval: a CRM update or a drafted client message is staged and waits for the advisor, while briefs, summaries and draft analyses are prepared for that person to review. This is the design Anthropic describes for Claude for Financial Advisors.